The watermark in the Claude Code iMessage plugin is the value that incoming rows are compared against to decide which messages are new. Once a second the plugin polls `chat.db`, the macOS Messages database, for `ROWID > watermark`. At boot the watermark is initialized to `MAX(ROWID)`, the highest row ID present at that moment, so a restart does not replay old messages.